Debugging a wedding seating-chart planner on Claude Opus 5.6, a developer prints Claude's reasoning and sees only empty strings. The workaround so far has been a prompt line begging the model to "explain every step in the answer." The Claude API has a setting for this. The `display` field of `thinking` defaults to omitted on Fable 5/5.1/5.2, Mythos 5/5.1/5.2, Opus 4.7+ and Sonnet 5+, which leaves the thinking text empty. Text arrives after opting in with `display: "summarized"`. In the TypeScript SDK:

```typescript
const response = await client.messages.create({
  model: "claude-opus-5-6",
  max_tokens: 16000,
  thinking: { type: "adaptive", display: "summarized" },
  messages: [{ role: "user", content: "Seat these 40 guests: ..." }],
});

for (const block of response.content) {
  if (block.type === "thinking") console.log(block.thinking);
}
```